**Q: What can I do with plugin marketplaces from code on Claude Enterprise? I don't even have the ID of ours, and there's an old one I'd like gone.**

The Plugins API gets you the ID but cannot delete the old marketplace. Call `GET /v1/organizations/plugin_marketplaces` to find a marketplace's ID, then `GET /v1/organizations/plugin_marketplaces/{marketplace_id}` to look that one up. `POST /v1/organizations/plugin_marketplaces/{marketplace_id}` sets the default installation setting for the marketplace's plugins, where an installation setting controls who can use a plugin.

Creating a marketplace, connecting it to a repository, and deleting it all happen in claude.ai, not through the API, so remove the old one there. The API calls need an Enterprise Admin API key: `read:plugins` for the two `GET` requests and `write:plugins` for the `POST`.